`$.store.get` and `$.fs.read` are mods API calls that a Claude Code mod test answers with stubs, hooks registered through `on` that return `{ value }`. The `store.get` stub looks up `e.key`. The `fs.read` stub receives `e.path` as an absolute path, so match it with `endsWith`.

```typescript
const saved = new Map([['count', 7]])
on('store.get', ($, e) => ({ value: saved.get(e.key) }))
on('fs.read', ($, e) => ({ value: e.path.endsWith('notes.md') ? '# Notes' : '' }))
```